**Picking a destination for a copied S3 file**

The destination of a file copied from S3 must be writable by the session's tools in Claude Managed Agents on Amazon Bedrock (beta). A path under `/mnt/workspace` is one such place. The destination must also stay off storage that sessions share. When the `mount_path` of an `s3_object` resource is not writable, the result is `s3_copy_error`, and when it sits on shared storage, the result is `mount_path_conflict_error`.

```json
{
  "type": "s3_object",
  "mount_path": "/mnt/workspace/orders.csv",
  "region": "us-east-1",
  "s3_uri": "s3://my-bucket/exports/orders.csv"
}
```